**Questions and answers on Ryan Law's guest lecture**

*Which lecture is this?*
It is "Back to Individual Contributor (IC)", a webinar in the Guest Lecture Series on Engineering Leadership, listed on claude.com with a date of December 17, 2026. An individual contributor, or IC, follows a different career track from a manager.

*Why is the speaker's career move described as unusual?*
According to the webinar's listing, people commonly treat engineering leadership as the same thing as managing people, and they often read a bigger team as progress. Ryan Law moved from Head of Engineering at Grab back to an IC role, which the listing calls a less common route.

*What will he say about the move itself?*
Law is to explain how he decided that IC was right for this stage of his career.

*Is the talk framed as settled advice?*
At least part of it is framed as ongoing learning. He is to share what he is still learning about leading as an IC while AI agents fundamentally change how software gets built.

*Does the session go beyond his own story?*
Yes. The listing says it covers what good engineering leadership looks like when code is cheap, and it names measurement, review and influence without a team as the subjects.

*Does Law speak for Anthropic?*
No. The listing states that the speaker's views are their own and don't represent Anthropic.